The frontend-design skill contains a lengthier prompt snippet that Anthropic recommended for earlier models, aimed at avoiding the generic patterns users call the "AI slop" aesthetic. Claude Opus 4.8 needs less frontend design prompting than those previous models did. Given more minimal guidance, it generates front ends that are distinctive and creative.